**Q: I only want Claude to answer comments in my repo through the Claude Code GitHub Action. Why does the Claude GitHub App ask for things like Discussions and Merge queues?**

The app isn't built for the Action alone. The Claude GitHub App at github.com/apps/claude serves every Claude feature that integrates with GitHub. That includes the Claude Code GitHub Action, Code Review, and auto-fix for pull requests in cloud sessions. A GitHub App carries one permission set for everything it does, so the install screen covers the needs of all those features together. As a result, some of the permissions you grant are never used by the Claude Code GitHub Action. The Action itself relies on three of them: Contents, Issues, and Pull requests, each with read and write access.